**Sorting chat project usage, and when it fails**

Chat project rows arrive in ascending project ID order unless `desc` is requested, and project ID is the sole field available for sorting. Explicit sorting also conflicts with some requests: combining it with `group_by[]`, or with a filter on `user_id` or `rbac_group_id`, yields a 400 error. The parameters involved are `order_by` (only `project_id`, other values give 400) and `order`, even when `order` is sent alone, on the Claude API's beta Get Chat Project Usage endpoint for Claude Enterprise organizations with a `read:analytics` key. This request is rejected:

```
GET /v1/organizations/analytics/apps/chat/projects?group_by[]=user_id&order=desc
```